**When Claude Tag speaks without being mentioned**

Claude Tag is Claude working inside a team's Slack workspace, available on Team and Enterprise plans. Wherever it is on, a mention guarantees a reply, but a mention is not always required. Whether Claude Tag answers unprompted depends on where the message is posted.

In a one-to-one direct message (DM), it replies without a mention, provided DMs are enabled. In a thread it has already joined, it keeps replying until someone quiets that thread. A top-level channel message is different: Claude Tag answers only sometimes, when it judges that it can answer the question or pick up the task. A top-level message in a group DM that includes Claude is treated the same way as a channel message.

Group DMs have no setting that covers them alone. They are governed by the `Allow direct messages` toggle and the `Who can tag Claude` setting, exactly as one-to-one DMs are, and they stop wherever Claude Tag is switched off for the workspace.

Two behaviors end unprompted replies in ways that people often don't expect. The first is a reaction. Putting 👎 on one of Claude Tag's replies mutes that thread, and Claude Tag returns when someone mentions it with a request.

The second is volume. Once a lot of messages have accumulated in a channel since Claude Tag's last post there, it stops reading the channel, so unprompted replies stop too. Claude Tag gives no notice when this happens. Mentioning it makes it start reading the channel again.